A session in Claude Managed Agents (beta) is an agent instance within an environment, and it acts as a state machine that tracks progress. The session records where the work stands, while events sent to it drive the actual execution. For that reason, creating a session with no events registers it without starting any work, and a user event such as `user.message` gets the agent going.